**I keep seeing "agents" mentioned for the Code Modernization plugin. What are they, and could one command launch hundreds without telling me?**

In the Code Modernization plugin for Claude Code, an agent is a separate Claude worker given a single job, such as reading one module or checking one rule, which then reports back. Steps run as agents, and the heavy steps start many of them at the same time. The heaviest is `extract-rules`, which started between 50 and 200 agents in the test runs made while the plugin was built. The plugin's README says you are told the count: every step that fans out states how many agents it will start, and `extract-rules` asks you before a big run.